One rare variety of the Claude API's 403 `permission_error` comes from the model server. The request has already passed the API's access check, and the model server then denies it. The message text identifies this case:

```
Access to this model requires an access grant your request does not have.
```

As with other 403 responses, it is not retryable, and the general fix is to check the organization's access and workspace settings in the Console.